**Questions and answers on Claude Code self-hosted environments**

*What are self-hosted environments, and when were they announced?*
They are a way to run Claude Code sessions on an organization's own infrastructure in place of Anthropic-hosted infrastructure. Anthropic's announcement that they were in public beta is dated August 6, 2026.

*Why did early users adopt them?*
Anthropic said it saw organizations in its preview program adopt them for a few key reasons, and it named three: network access, customizability and compliance.

*What does network access mean in this context?*
Sessions run inside the organization's network. From there they can reach internal services, databases and registries without those systems being exposed to the public internet.

*What does the compliance reason refer to?*
It refers to source code and build artifacts staying on infrastructure that the organization controls. The conversation is handled differently: prompts, responses and tool results, which can include code that Claude reads, are sent to Anthropic for inference.

*Is this the same as Remote Control?*
No. Remote Control is for continuing, from a phone or browser, a session that runs on a developer's own machine. Such a session is tied to the user who ran `claude`, and it ends when that machine stops running it. Sessions in a self-hosted environment run on shared infrastructure operated by the organization's platform team, and any user can use the environment.